**I sent settings along when setting up a Slack channel for Claude Tag and the request was refused. That rolls the whole thing back, so the channel isn't set up, yes?**

Not if the refusal came from the settings. With `POST /v1/organizations/claude_tag/slack_channels` in the Claude beta API, setting the channel up and applying `settings` are two separate steps, and `settings`, when sent, is applied the way a channel update applies it. If that second step is refused, the response you receive is the refusal, but the channel remains set up with every setting unset. The error's `details.slack_channel_id` holds the channel's identifier, so you can still identify the channel that was set up.